Lena wants a helper in Claude Code to try a risky framework upgrade while she keeps editing her own files. Her workaround has been a second manual clone of the repository. A custom subagent with `isolation: worktree` in its frontmatter replaces that, because it runs in a temporary git worktree, a separate checkout.

```yaml
---
name: upgrade-tester
description: Tries framework upgrades and reports breakage
isolation: worktree
---
```

The starting point matters when she is on a feature branch. By default, the worktree branches from the repository's default branch rather than from the parent session's `HEAD`. The subagent's Bash and PowerShell commands fail with an error if their working directory resolves to her main checkout. If the subagent leaves the worktree unchanged, Claude Code can remove it.